**MCP sampling relocates AI integration complexity**

Sampling in the Model Context Protocol (MCP) is the technique in which a server asks its connected client to call a language model such as Claude. Its essential effect is to move the complexity of AI integration off the MCP server and onto the MCP client. The client often already has the necessary connections and credentials in place for making those calls.